A recipe publisher has an agent assemble a weekly meal plan that must meet a long checklist. The developer wants to allow more rounds of revision than it gets now, and wonders whether 50 is possible.

In Claude Managed Agents, the job starts with a `user.define_outcome` event, under which the harness grades each iteration against a rubric (the checklist) and the agent revises. The event's `max_iterations` field controls the number of iterations. It is optional, defaults to 3 when left out, and has a maximum of 20, so 50 is out of range. The developer settles on 10 in the TypeScript SDK's beta namespace:

```typescript
await client.beta.sessions.events.send(session.id, {
  events: [{
    type: "user.define_outcome",
    description: "Write the weekly meal plan as plan.md",
    rubric: { type: "text", content: "- One row per day, no empty sections" },
    max_iterations: 10, // optional; default 3, max 20
  }],
});
```